# Questions and answers: web pages in Claude Desktop on 3P

**Can Claude work with websites in Claude Desktop on third-party (3P)?**
Yes. In tasks and in Code sessions, it does so through Claude in Chrome or through the built-in browser.

**What is Claude in Chrome?**
It is a browser extension made by Anthropic. With it on, Claude opens and works in tabs in the user's own Google Chrome or Microsoft Edge, making use of the tabs and sign-ins that already exist there. On 3P it is limited to organizations managed from the Enterprise Admin Console.

**Does the extension change where model requests are sent?**
No. They still go to the organization's inference provider.

**What does a user see when the built-in browser is on?**
Tasks and Code sessions gain a **Browser** pane. The user can open any site in it and sign in there.

**Which actions can Claude take in the Browser pane?**
Claude can open a page and read it, click, type, complete forms, capture screenshots and run JavaScript on the page.

**Are there sessions in which Claude can't use the pane?**
There are two: an SSH remote session, and a Code session in Windows Subsystem for Linux (WSL).

**A site sent a sign-in code. Will Claude find it?**
In Claude Desktop on 3P, Claude can find sign-in codes only once that capability has been turned on. Until then, it can't.

**Can Claude attempt a CAPTCHA?**
The **Let Claude try** option for CAPTCHAs isn't available in Claude Desktop on 3P.